Order is stated twice in the ticket routing prompt that Anthropic offers as an example for Claude. The main instructions sequence the steps, beginning with "First, write a one-sentence summary of the request inside <summary> tags." The next step begins "Then, output the appropriate classification label for the request inside an <intent> tag." After the sample tickets, the prompt ends by restating that the summary precedes the label and by limiting the response with the words "Return only the summary and the intent."